**A 400 error when task budgets meet compaction**

If an application that uses a task budget starts receiving 400 errors once it summarizes its conversation, check which budget fields it sends. With on-demand compaction on the Claude Messages API (beta, `compact-2026-09-04` header), one budget value is rejected both alongside the `compaction` parameter and on later requests whose `messages` include the summary's `compaction` block. The value to omit from those requests is the budget's `remaining`, at the path `output_config.task_budget.remaining`.